Kenji keeps his blocked commands in a `.claude/settings.json` that git ignores. Whenever he starts Claude Code in a separate worktree, he copies that file over first, and whenever he resumes yesterday's session, he sets his one-off restrictions again.

Claude Code 2.1.361 (January 6, 2027) covered both habits. It changed `--worktree` sessions to keep the `permissions.deny` rules and most `permissions.ask` rules of a git-ignored or untracked `.claude/settings.json`. It also changed resumed sessions to keep the deny and ask permission rules that were set for that session alone.

Two limits matter to Kenji. Only most of the ask rules are kept in a `--worktree` session, not all. Hooks are a separate matter: the same release added a start-up warning when a `--worktree` session can't run the hooks of such a file.